**High-resolution images: the new limits**

High-resolution image support raises two limits on Claude Opus 5.6 relative to Claude Opus 4.6, 4.5 and 4.1. The long edge goes from 1,568 pixels to 2,576, and the visual token limit goes from 1,568 to 4,784. There is nothing to turn on, because the support is automatic. The added detail has a cost: an image at full resolution can consume about three times the tokens. Where a task doesn't call for that detail, downsample the image before sending it.